Mei is moving a library catalogue assistant to the Python Agent SDK. Her older code already describes each tool's behavior with objects built from the MCP SDK's `mcp.types.ToolAnnotations`, and she has budgeted an afternoon to rewrite them all.

That rewrite is unnecessary. The Agent SDK's `tool()` decorator takes behavioral hints through its `annotations` argument, and the Agent SDK accepts annotations of either type: the MCP SDK's class or its own `ToolAnnotations`, imported from `claude_agent_sdk`.

The Agent SDK's class extends the MCP one with a `maxResultSizeChars` field. That field sets how many characters of a tool's text result, up to 500,000, Claude Code keeps inline in the conversation instead of saving to a file. The typed field requires Python Agent SDK 0.2.140 or later. Mei can leave her existing objects alone and use the Agent SDK's class for the tool that returns long catalogue listings.